**I changed one word in a tool description, and suddenly nothing in my Claude API request was read from cache, not even the system prompt I never touched. Why?**

Prompt caching in the Claude API follows a prefix hierarchy: `tools` → `system` → `messages`. A change at one level invalidates that level and every level after it. Tool definitions sit first, so modifying one invalidates the entire cache, meaning tools, system and messages together. Your system prompt was unchanged, but it comes after the edited tools in the prefix.

The same ordering tells you the reach of other edits. A change at the `system` level invalidates system and messages, and a change at the `messages` level invalidates the messages cache.